A freelance web developer keeps telling her coding assistant the same thing about her client's project, and she wants a fast way to make it stick. On the same afternoon, a long test run comes back and she wants to read all of it.

Claude Code, Anthropic's agentic coding tool for the terminal, addressed both needs in version 0.2.54. Starting a message with `#` quickly added it to Memory:

```
# Use tabs for indentation in this project
```

For long tool results, meaning the output of something Claude ran, pressing ctrl+r showed the full output. The same 0.2.54 release also added support for the MCP SSE transport, so MCP servers could be connected to Claude Code over SSE.